Between steps, a podcast-guest booking agent used to post little notes in its sidebar, such as "Found three open slots, drafting the invite next." Since the move from Claude Opus 5 to Claude Fable 5.2, tools still run but the sidebar is empty.

The notes changed containers. Claude Opus 5 returns text written between tool calls as `text` blocks. Claude Fable 5.2 returns that narration as progress-update `thinking` blocks, with at most one before each tool call.

The fix has a request side and a rendering side. In the request, set `thinking.display` to one of two values:

- `"updates"`, which is in beta, delivers the progress updates as text while the reasoning stays hidden.
- `"summarized"` delivers both.

In the interface, render the non-empty `thinking` blocks that sit between `tool_use` blocks. For a sidebar meant to show only status notes, `"updates"` fits.